A student building a debate practice app needs two things on screen: the words each speaker says, and a small label showing which language the captions are in. She is unsure whether one listener supplies both.

The Zoom Video SDK for Web has two events for these jobs, as described in the Zoom plugin's live transcription guide in Anthropic's knowledge-work-plugins repository. The `caption-message` event fires when transcription text is received, and its payload contains the text, the speaker and the done flag, which is `false` for interim text and `true` for final text. The `caption-status` event fires when status changes, and its payload contains the language and enabled state. Her transcript panel listens to the first and her label to the second.

```javascript
client.on('caption-message', (payload) => {
  const { text, displayName, done } = payload;
});

client.on('caption-status', (payload) => {
  console.log('Caption status:', payload);
});
```